`thread_fingerprint_mismatch` is the error code on a 400 response from the Claude API's message threads beta. It appears when a continue request gives a fixed field a value that differs from the one on the create request. Fixed fields are the settings that must match throughout a thread, such as `model` or `thinking`. The error message names the fields that differ, so you can see which values to restore.